Helen is the finance director of a mid-sized logistics group whose board has asked who might be worth acquiring. She is starting from nothing and needs the widest reasonable set of candidates on the page before anyone argues about favourites.

That first, broad set is what the `creating-tables` skill in the Grasp plugin for Claude is for. Grasp is a marketplace plugin of deal-work workflows, and this skill is used when someone wants to find, build, generate, source, map or import a long list or source universe, the starting pool for later work. The pool can consist of companies, targets, peers, competitors, buyers, acquirers, investors or M&A/deal transactions. Helen's request for a long list of targets falls within that scope. Because importing is among the listed actions, the same skill also covers bringing in a list rather than building one.